The operations director of a food bank wants her staff to use Claude for grant drafts and volunteer schedules. Her first idea is to buy several Claude Max subscriptions and ask whether a charity gets a lower price on them.

Max is the wrong place to look. It is a plan for individual consumers, and Anthropic offers no standard discounted pricing on the individual plans (Pro, Max and Ultra). Organizations using Claude with a team belong on the Team or Enterprise plans, and those are the plans where nonprofits can save. Through Claude for Nonprofits, eligible nonprofit organizations can get discounted pricing on Team and Enterprise plans. She should look into Claude for Nonprofits to see whether the food bank is eligible.